**Q: Can't I catch extraction problems by checking clinical-note-extract's output after the run?**

Not for three of them, according to the `failure-modes.md` file of Anthropic's clinical-note-extract skill (anthropics/healthcare repository). It calls failures 1, 6 and 7 silent, because the output carries no signal that anything went wrong:

- Batched-document recall collapse, where findings in later notes are missed when notes share one prompt.
- Silent output truncation, where a partial list is presented as complete.
- Unit/value confusion on numerics, such as swapped or implausible numbers.

The file concludes that the guard for these has to be structural rather than a post-hoc check. The structural guards it names are one note per call, an explicit completeness count and a range flag.